**Our team built on the Claude Agent SDK rather than raw API calls. Is Claude Managed Agents only a migration target for people who wrote their own loop?**

No, both starting points have a migration path. Claude Managed Agents, which is in beta, replaces a hand-written agent loop with managed infrastructure. You can move to it from a custom loop built on the Messages API or from the Claude Agent SDK.

The work differs by origin. Someone coming from a Messages API loop hands most of that loop code over to the service. An Agent SDK team already thinks in agents, tools and sessions, so the change is where things run: the SDK runs in a process you operate, and Managed Agents runs in Anthropic's infrastructure. Most of your migration is mapping SDK configuration objects to their API-side equivalents. On Amazon Bedrock, parts of the standard migration guidance don't apply as written.